Dmitri freelances for three clients, and each has asked for the same tool: a report of which staff members a company Plugin is meant for. One client is a Claude Enterprise organization, one has only a Claude Platform (Claude Console) organization, and one is an organization with HIPAA readiness enabled.

The data comes from the Plugins API, through `GET /v1/organizations/plugins/{plugin_id}/installation_settings`, which lists an organization-owned Plugin's installation settings. The Plugins API is available to Claude Enterprise organizations only. It is not available to Claude Platform (Claude Console) organizations, and it is not available to organizations with HIPAA readiness enabled.

Dmitri can build the report on this API for the first client alone. He confirms each organization's type before he quotes the work and tells the other two clients that the Plugins API is not available to them.